A producer at a small animation studio watches new video and image generators come out faster than her two engineers can test them, and she wonders how other small companies keep up. One account appears in "The Claude Code guide for startups" by Michael Segner, dated August 20, 2026. There Alex Mashrabov, co-founder and CEO of Higgsfield, said that new video and image models arrive constantly and that each one requires new skills, evaluations, routing logic and production testing before deployment. According to Mashrabov, Claude Code compressed that cycle from days to hours, which let Higgsfield identify issues in production and deploy fixes in the same session. He tied the gain to company size: "When you're competing against companies with 10x the headcount, that kind of leverage changes everything."